The worker-classification skill in Anthropic's employment-legal plugin (claude-for-legal repository) holds that classifying an existing worker arrangement is a liability assessment, not a planning exercise. The remediation implications it lists are back pay (overtime, meal/rest premiums), unpaid employer-side payroll tax, benefits eligibility that was denied, unemployment and workers' comp back-exposure, state penalties (PAGA in California) and IRS § 530 relief analysis. In strict-test jurisdictions with ongoing work, it adds the prospective exposure of letting the arrangement run another day.